"Ask every time" is the saved logins mode in which Claude needs your approval before it signs in to a website with stored credentials. When Claude needs the login, check the site and username on the card, select "Allow once," and confirm it's you with your passkey. The card also offers "Enter manually" and "Deny." Saved logins are in beta and rolling out gradually on Pro, Max, and Ultra plans in the US.